**Per-turn `metadata`, `stop_sequences` or `service_tier` on a continue request: allowed?**

Allowed. In a Messages API message thread (beta header `message-threads-2026-08-12`), a continue request is a follow-up that sends only new messages plus `"thread": {"type": "continue", "previous_message_id": "<previous response id>"}`. It may set `max_tokens`, `stop_sequences`, `stream`, `metadata` and `service_tier` differently from the turn before.

The same freedom covers any field outside two restricted groups. `system` and `tools` belong to the create request only. The fixed fields must match on every request: `model`, `tool_choice`, `thinking`, `context_management`, `output_config`, top-level `cache_control`, the `anthropic-beta` set, the `skills` in `container`, and `mcp_servers` apart from authorization tokens. `fallbacks` is a special edge case, so don't assume the general rule covers it.